**Is `helm upgrade` on its own enough to flip one self-hosted Claude Managed Agents environment on GKE from Agent Sandbox `v1alpha1` to `v1beta1`?**

No, it sits between two other commands. From the top directory of your server's release archive, delete the warm pools, upgrade the sandbox chart, and restart the dispatcher (which gives each session its sandbox pod) and any egress gateway:

```bash
kubectl -n cma delete sandboxwarmpools --all
helm upgrade cma kubernetes/chart --namespace cma -f cma-values.yaml --wait
kubectl -n cma rollout restart deployment
```

Substitute the environment's own namespace, Helm release, values files and `--set` options. Go on with the move only after the upgrade succeeds. When a conflict on `.spec.replicas` is the only failure, repeat the step with `--force-conflicts` added to `helm upgrade`.